Week 2 is when a study plan will break if the student has overstated the hours available for studying. The warning exists because the plan relies on the hours that the student reports, and it comes from the study-plan skill of Anthropic's claude-for-legal law-student plugin, which counts scheduling the student's life among the things it does not do.